Leaving a required field out of a hand-built Workload Identity Federation request, or garbling an ID's format, is treated as bad input by Anthropic. A malformed rule ID should be compared with the real `fdrl_` value for `federation_rule_id`. A `workspace_id` must be a well-formed `wrkspc_...` ID or the literal `default` (which works but is deprecated); otherwise the response message states which format is expected. All of these come back from `POST /v1/oauth/token` as `400 invalid_request_error`, using the standard API error shape.